Members of a community garden fill in a clunky form with date pickers whenever they want an alert to check seedlings or turn the compost. Their volunteer developer would rather let them write an ordinary sentence, such as "remind me to water the tomato starts a week from Thursday," and have an alert scheduled.

Claude with custom tools fits this, as taught in the reminder project of the Claude Academy course "Claude with Google Cloud's Vertex AI". Custom tools are abilities that the developer builds and Claude calls. Three are needed: one for getting the current date and time, one for adding a duration to a date and time, and one for setting a reminder. With all three, Claude can take natural language requests about reminders and convert them into actual scheduled notifications. Without them, Claude lacks the exact time, is not always reliable at date addition, and cannot create reminders.